One session can run its built-in tools in your AWS account while another runs them on your own machine, because Claude Managed Agents on Amazon Bedrock (beta) lets you pick the sandbox separately for every session. Both locations belong to you, the developer. The built-in tools that run in the chosen sandbox are known collectively as the agent toolset.